A toy company's web team starts a new Slack channel from its public #storefront channel to rebuild the checkout. Claude picks up #storefront's standing guidance there and runs in the same place, yet uses the workspace's model instead of the one chosen for #storefront.

Claude Tag calls the new channel a code channel: one started from another channel, its parent. In the Claude Tag API (beta, Claude Enterprise organizations only), the parent counts as an extra inheritance level between the code channel and the workspace, but it contributes just two things: the instructions and the environment. To get the parent's model, the team sets `model` on the code channel with Update Slack Channel.

The extra level exists only while the parent is a public channel in the same workspace. Otherwise it contributes nothing.